**Which setups shouldn't use the built-in renewal steps when an MCP tunnel's server certificate expires? I look after a mix of installs on Claude Enterprise.**

The renewal steps are for a certificate that the tunnel's setup component issues, run in a cluster or on the first Docker Compose host. Two kinds of install skip them.

The first is an install where you issue the server certificate. You renew that certificate yourself.

The second is an added Docker Compose host, meaning one that copies its certificate from the first host. Don't renew there. Check whether the first host's certificate also needs renewal, renew it on the first host if so, and then copy the new certificate over to the added host.